An organization that handles requests for higher spend limits through the Claude API has four operations available: listing the requests, getting one request, approving a pending one and denying a pending one. All four paths begin with the same prefix:

```
/v1/organizations/spend_limit_increase_requests
```

In the organization section of the Claude API reference, these list, get, approve and deny endpoints are grouped as the spend limit Increase Requests resource.